Eight months ahead of a Model Context Protocol specification release, a roadmap is put forward and maintainers and Working Groups give their feedback on it. Six months ahead, the priorities are published and MCP proposals (SEPs) start to receive scheduled reviews. SEP-3398, the release process proposal accepted 2026-10-14, treats the earlier point as the start of planning and the later one as the opening of Core Maintainer review.